The Claude Agent SDK is a collection of tools that helps developers build agents on top of Claude Code. It is built on the same harness that powers Claude Code. For StackBlitz, the company behind the vibe coding tool Bolt, that shared foundation meant it could inherit Claude Code's underlying capabilities without having to match the investment that goes into Claude Code.